**Turning reasoning off and still getting rejected**

Farah runs a ticket classifier and wants Claude to answer without reasoning first. The model's entry says that is allowed, but her request is refused anyway.

In the Claude Models API (`GET /v1/models`), two entries of `capabilities.thinking.types` describe thinking turned off: `disabled`, and `between_tools`, where short progress updates written between tool calls return as thinking blocks. Each is false exactly when a request sending that type gets a 400 from the model. `disabled` is also true on a model that does not support thinking, so a true value there does not show that the model can think; `capabilities.thinking.supported` reports that.

A true value does not guarantee success, either. A request sending `disabled` or `between_tools` can be rejected for another reason, such as an effort level the model does not allow with thinking off. Farah's next step is to review the effort level in her request.